Stock levels for a beekeeping supplies shop live in a PHP backend that only the shop's own code can query. A helper agent drafting restock orders needs those numbers, and the developer isn't sure how the request reaches the backend or how the answer gets back.

In Claude Managed Agents (beta), this is a custom tool: the agent calls it, and your client supplies the result. When a subagent makes the call, it is cross-posted to the primary thread (the session-level event stream) as an `agent.custom_tool_use` event. The backend runs its query, then posts a `user.custom_tool_result` event with `custom_tool_use_id` identifying the call. The server passes it to the right subagent thread.

Field spelling depends on the SDK. PHP uses `customToolUseID`, Java uses `customToolUseId`, and C# and Go both use `CustomToolUseID`.